Dmitri wrote a small program that works out each engineer's Claude Code rules at launch. After his latest change, Claude Code won't start, although the program exits cleanly.

His program is a `policyHelper`: an executable named by an MDM policy or managed settings file, which Claude Code runs at startup to compute managed settings. Claude Code treats the `managedSettings` object it emits more strictly than other managed sources. Individual entries get the same repairs, so one invalid permission rule can be skipped. But where a deployed file would generally have a still-failing value dropped, any schema violation that survives in helper output fails the entire helper run. At startup, Claude Code then refuses to start, exactly as it does when a helper exits non-zero. Dmitri has to fix the object his program emits.